**A lookup that fails on capitalized team names**

Lena adapts a ticket-sorting sample for her school's IT desk. She names her teams `"Hardware"` and `"Accounts"`, and the dictionary lookup fails right after the script prints its selected route.

She is using the Python `route` function from the Claude Cookbook notebook "Basic workflows" (December 19, 2024), where `routes` maps team names to specialized prompts. The helper `extract_xml` pulls the model's choice out of the `<selection>` tag, and the function normalizes it before a direct lookup:

```python
route_key = extract_xml(route_response, "selection").strip().lower()
selected_prompt = routes[route_key]
```

`.strip()` removes surrounding whitespace and `.lower()` lowercases the text, so `route_key` can only match a lowercase key. Lena's fix is to rename her keys:

```python
routes = {
    "hardware": "You handle device problems.",
    "accounts": "You handle login problems.",
}
```

The function is a sample for demonstrating routing and is not production code.